**`ls /usr/bin/bwrap /usr/bin/socat` shows a file missing on one Ubuntu device. Claude Desktop would simply refuse to run commands without the sandbox, right?**

That belief is mistaken. Without `bubblewrap` and `socat`, Code sessions in Claude Desktop on third-party (3P) on Linux run commands outside the sandbox. If either `/usr/bin/bwrap` or `/usr/bin/socat` is missing, install `bubblewrap` and `socat`. The offline package doesn't include them, and installing it with `--no-install-recommends` skips them.

Having both files isn't the whole story on newer releases. On Ubuntu 24.04 or later, AppArmor can also block the sandbox. Shell commands in Code sessions then fail or run outside the sandbox, so check AppArmor on those devices too. What to do about it depends on your Ubuntu version.